The owner of a small machine shop is choosing among four ways to add capacity. One of them ranks low on his weighted scores, but he keeps collecting quotes for it as a backup and wonders whether the effort is justified.

The trade-study-report skill in the Claude for Manufacturing plugin asks this in its sensitivity analysis, which recomputes a trade study's ranking as the criterion weights vary: is there an option that never wins under any plausible weighting? If there is, the skill tells Claude to say so. An option that loses across the entire plausible range, the range a reasonable reviewer would consider, "isn't a close alternative" and is "not actually in contention." The memo can then recommend dropping it from further consideration rather than carrying it forward as a hedge. If his backup loses at every plausible weighting, that recommendation applies to it.